**Our retries run on Microsoft Foundry hosted on Azure. Which Claude models can use fallback credit there?**

Four models: Claude Opus 5.5, Claude Opus 5, Claude Sonnet 5.6 and Claude Sonnet 5.5. On Microsoft Foundry (hosted on Azure), fallback credit is in beta and works through the Messages API.

Fallback credit makes it cheaper to retry a refused request on a different model. The refusal carries a `fallback_credit_token`, and a retry that sends the token back is billed as though the conversation had been on the second model from the beginning. Since the feature is in beta, send a beta header such as `fallback-credit-2026-07-01` on both the first request and the retry.